To choose which workspace gets archived through the Claude API, a caller writes that workspace's ID into the request URL. With an ID such as `wrkspc_01AbCdEfGhJkLmNpQrStUvWx`, the request line reads:

```
POST /v1/organizations/workspaces/wrkspc_01AbCdEfGhJkLmNpQrStUvWx/archive
```

That slot in the URL is the string path parameter `workspace_id`. The beta Archive Workspace endpoint has no other path parameter.